**Q: Quick rundown of plain Claude Sonnet 5, please. Strengths, image handling, effort options, anything surprising.**

Claude Sonnet 5 is an earlier Sonnet (Claude Sonnet 5.6 is the current one) that reaches near-Opus quality on coding and agentic work. For images it has high-resolution vision at 2576px. Its `effort` parameter takes five levels: `low`, `medium`, `high`, `xhigh` and `max`.

The surprise is the tokenizer, the component that splits text into tokens. Sonnet 5 introduced a new one, and the same text comes out at about 30% more tokens than on Claude Sonnet 4.6. A document that counted as 10,000 tokens on Sonnet 4.6 would be roughly 13,000 on Sonnet 5. Claude Sonnet 5.5 uses the same tokenizer as Sonnet 5.